The role of `tool_removal` is to retire a tool in the middle of a Claude API conversation while its definition remains in the `tools` array. Leaving the definition matters for preserved thinking, whose prefix check verifies that the conversation before a replayed `thinking` block is unchanged: deleting the entry causes the break `tool_set_changed`. Should the model call the withdrawn tool anyway, the harness answers with an ordinary "not available" error. The block depends on mid-conversation system messages, so a model without them, such as Claude Sonnet 5, does not accept it.